**Tracking stopped or prompted tool calls in Claude Code telemetry**

A tool call in Claude Code does not always run straight through. The sandbox, a hook, a safety check, auto mode or a permission rule may stop it, raise a prompt for it, or send it back. A team that collects Claude Code's OpenTelemetry data and wants a record of every such case can look for the event introduced in version 2.1.307 (October 21, 2026), whose name is `claude_code.safety_event`.